**My connector's server returned an upload URL. How can I check that my storage takes the file before I try it in Claude?**

Send the file yourself from a machine outside your network. For the experimental MCP files extension (`io.modelcontextprotocol/files`), use the method and headers of the upload target that your server returned, and replace `FILE` and `URL`:

```bash
curl --http1.1 --ipv4 --request PUT --data-binary @FILE \
  --header 'Content-Type: application/pdf' --header 'Expect:' --max-time 80 \
  --output /dev/null --write-out '%{http_code}\n' 'URL'
```

The command prints your storage's status, such as `200`. If the target lists no `Content-Type`, write `--header 'Content-Type:'` so that curl doesn't add its own. For a file over 200 MiB, raise `--max-time` to 30 plus one second for each 4 MiB.